Get Plugin (`GET /v1/organizations/plugins/{plugin_id}`), in the Claude API's Plugins API for Claude Enterprise organizations, returns a Plugin object. A sample 200 response has `"type": "plugin"` and includes `id`, `name`, `display_name`, `description`, `manifest_version`, `marketplace_id`, `owner`, `created_at`, `updated_at` and `created_by`. This excerpt shows them:

```json
{
  "id": "plugin_01JyHfbRkZvD1gW7oTqXc3Ne",
  "created_at": "2026-03-14T09:26:53.589793Z",
  "created_by": {
    "email_address": "user@example.com",
    "type": "user_actor",
    "user_id": "user_01WxYzAbCdEfGhJkMnPqRsTu"
  },
  "description": "Reviews pull requests against your team's conventions.",
  "display_name": "Code Review Helper",
  "manifest_version": "1.2.0",
  "marketplace_id": "marketplace_01HxQ3v9KpZ2mTn8RwLc4Ys7",
  "name": "code-review-helper",
  "owner": {
    "type": "organization"
  },
  "type": "plugin",
  "updated_at": "2026-03-14T09:26:53.589793Z"
}
```